**Q: So if a contract review comes back clean, the commercial-legal stakeholder-summary skill is fine with a summary that basically says go ahead and sign? No extra paragraphs needed?**

A: That's correct. The stakeholder-summary skill in Anthropic's claude-for-legal repository, which compresses a completed contract review for a business reader, instructs Claude that when the honest summary is "this is fine, sign it," it should say exactly that. The skill also warns against the opposite habit: "Don't pad a clean review into three paragraphs to look thorough." The condition is that the short verdict must be the honest one, so the guidance applies to reviews that really did come back clean.